A controller reviewing a profile of a services company sees that the target reports no separate figure for research spending, and he is unsure what belongs in that row. S&P Global's tear-sheet skill settles it for the Corporate Development (Corp Dev) format: when R&D expense isn't separately reported, Claude is told to write "Not separately disclosed" in the row rather than "N/A". The reasoning is that the absence is itself informative. It suggests that R&D may be embedded in COGS (cost of goods sold) or SG&A (selling, general and administrative expense). The row in question is R&D Expense, in the tear sheet's 3-year Financial Summary.